**Booking ten minutes with the right person**

An airline crew briefing tool needs to replace a charter company's refresh token, which is nearing its 1-year expiry. The developer's usual contact there is a dispatcher with no special role. The tool uses Linked billing in Claude Platform OAuth, a beta service.

Because billing through the connection stops from the unlink until the new code exchange succeeds, the developer first agrees on a time with someone who has the Admin or Billing role in the charter company's Claude organization. At that time:

1. Unlink the customer if its user profile shows **Linked**.
2. Send the customer to approve again, using the existing user profile and the same scope, which includes `offline_access`.
3. Save the new `connection_id` and the new OAuth tokens over the earlier ones.

The profile then reads **Linked** again.